**Q: We have a shared internal CA that lots of teams request certs from. Is it OK to issue our Claude Enterprise MCP tunnel's server certificate from it and let the stack handle renewal?**

No on both counts. With the "Your own server certificate" option, the certificate authority (CA) must be dedicated to the tunnel. Anyone who holds a connect token for the tunnel can impersonate your proxy if they can get a certificate for your tunnel domain from your CA, so a CA that serves many teams is the wrong choice.

Renewal is also your job. Under this option, the deployment runs neither a setup component nor a renewal job, so you must renew the server certificate yourself before it expires.